Imagine that a person adds your connector in Claude, picks **Continue with Claude** (beta), and your sign-in request to `auth.claude.com` fails with something other than `access_denied`. Your first move is to hold on to the authorization request that Claude sent and let the person retry. When the second try doesn't work either, end the flow by redirecting to Claude's `redirect_uri`, carrying Claude's `state`. The error to attach in this situation is `error=server_error`.